**Undoing the temporary `0` in `CMA_SANDBOX_WORKSPACE_KEEP` or `dispatcher.retentionDays`**

`CMA_SANDBOX_WORKSPACE_KEEP` or `dispatcher.retentionDays` returns to its noted value only after your usual limit has passed since a self-hosted Claude Managed Agents restore, and on some older releases only after you upgrade again. Sessions idle for longer then lose `/workspace`, so first reset the idle time of those you unpaused. Edit the files of the release running at that time. With no noted value, remove the `.env` setting so the default applies; on Kubernetes, leave `0`, the default. Apply with `helm upgrade` on the sandbox chart or `docker compose up --build -d`, which stops running sandboxes.